**The `/cost` command in Claude Code**

`/cost` is a Claude Code command for people who signed in with an API key. It displays the running spend for the current session.

```
/cost
```

API key usage, whether through Console, Bedrock, Vertex, or Microsoft Foundry, is billed per token and has no hard stop, so this command is how a user can check what the session has cost so far.